`updated_at.*` bounds are deprecated in any Compliance API List chats request that also passes `user_ids[]`, and after September 22, 2026 that combination is rejected with a 400 error. A Claude Enterprise organization that keeps a set of custodians (named users, as in a legal hold) current by update time should instead run the organization-wide `order_by=updated_at` walk without `user_ids[]` and pick out those users' chats. The user-filtered listing remains the choice for exports ordered by `created_at`.